**Decision guide: choosing how to use Claude with office files**

**Which suite holds the files?** Anthropic offers Claude in two suites. Claude for Google Workspace, an add-on in beta, covers Docs, Sheets and Slides. Claude for Microsoft 365 covers Excel, PowerPoint, Word and Outlook. A team whose work is in a Google spreadsheet uses the first, and a team working in Word or Outlook uses the second.

**What if the organization uses both?** Teams can use Claude in whichever suite they work in. Anthropic says that the sidebar will feel familiar to such an organization.

**Inside the app or inside Claude?** Claude for Google Workspace allows either. Bringing Claude into Google Docs, Google Sheets or Google Slides lets it draft, analyze and build in the file that is open. The alternative is to work on the files directly in Claude.

**Will the task be repeated by other people?** If so, consider a skill, which is a process saved for reuse. When a process works in Claude for Google Workspace, a user can save it as a skill, and the team then runs it the same way in Docs, Sheets and Slides.

**Which terms govern the data?** For Claude for Google Workspace, the answer follows from the plan:

- On a consumer plan, Anthropic's Privacy Policy sets out how data is handled.
- On a team or enterprise plan, Anthropic's Commercial Terms and DPA set out how data is handled.